An executor model may run `ls`, `cat`, `grep` or `find` to orient itself without consulting the advisor model first. Before its first `write_file`, `edit_file` or state-changing bash call, however, it must call the advisor, either in that turn or earlier, even for a one-line edit. Difficulty plays no part in the decision. Anthropic calls this checkpoint the "Hard rule" and includes it in both the alternative Haiku prompt and the Opus checkpoint prompt for the Claude API's advisor tool (beta).